**I'm writing a cleanup job that removes any plugin our CI didn't publish. Is that a safe use of the Claude API's delete endpoint?**

No, Anthropic's documentation warns against exactly that. A Plugin that your pipeline did not create might have been added in claude.ai by a member or an administrator, so that alone is no reason to delete it.

```
DELETE /v1/organizations/plugins/{plugin_id}
```

Delete Plugin is permanent. It removes the Plugin together with every version it holds, with the same effect as an administrator deleting it in claude.ai. Its reach also goes beyond organization-owned Plugins: the target may belong to the organization or to a member, even a member who has since left the organization.